Devin, the AI software engineer made by Cognition, has a long-range future that goes past the role of an IC (individual contributor) engineer, according to co-founder and CPO Walden Yan. In a Q&A with Anthropic, Yan called this "the far-out vision." It has three parts: giving Devin much higher-level goals, having it come up with its own tasks, and having it spin up its own engineering team to execute on them.